A researcher who wants to analyze a dataset, search the literature, and examine results without leaving a Claude chat is looking for Claude Science, the collection of plugins and interactive viewers built for that work. Anyone searching for the separate desktop app of the same name should know that it has closed, because Claude Science now lives within Claude itself. Work from the former app can be brought over through the page at claude.ai/move-claude-science.